When people try to memorize a list of words, they tend to keep the first few and the last few and lose the ones in between. The opening words were rehearsed more often (primacy), the closing words are still fresh (recency), and the middle words have neither benefit. Plotted by position, recall is U-shaped. Psychology calls this the serial position effect and has examined it for more than a hundred years. It matters when prompting Claude because large language models show this same pattern with the information given to them.